**Is swapping the model name enough for a manual fallback retry?**

*After a refusal I resend the identical body to a different Claude model. What else could fail?*

Your retry gets the same validation from the fallback model as any other request, so every model-dependent field needs a look. Set `model` to the fallback model's ID as written on your platform. Make sure `output_config.effort` is an effort level that the fallback model offers. If the request uses async tools, the fallback model has to support them. Tool settings can differ too: forced tool use is accepted by Claude Haiku 5.5 and rejected by Claude Sonnet 5.5, so a request moved unchanged from the first to the second would be rejected.